# Memo to the C# and Go teams: Claude Opus 5.6 request rules

Our services are moving to `claude-opus-5-6` from several different models. The starting model makes no difference to the rules below: a Messages API request that breaks any of them can return a 400 error. The complete set covers data retention, thinking, conversation history, tool choice, sampling parameters, prefill, the computer use toolset, the advisor model and the fallback list. This memo handles the items that live in request-building code, using the field names of the C# and Go SDKs.

1. **`Thinking`.** Leave it unset, or give it the type `"adaptive"`. Claude Opus 5.6 runs adaptive thinking in both cases. Where a service wants less thinking, lower its effort level.
2. **`ToolChoice`.** Only two types are accepted, `auto` (the default) and `none`. A forced tool call is not available on Claude Opus 5.6, so a handler that depends on a tool being called should request that call in the prompt. Colleagues on Java and PHP will see this field as `toolChoice`, and the raw API name is `tool_choice`.
3. **Sampling.** Stop sending `temperature`, `top_p` and `top_k`.
4. **`Messages`.** The list must not finish with a prefilled assistant turn, meaning an assistant message written by our code for the model to continue.
5. **`Fallbacks`.** Fallback models are a beta feature. Each entry in the list has to be a permitted fallback model for Claude Opus 5.6, so compare existing lists with the permitted set before deploying.

Please search shared helpers as well as call sites, since defaults for these fields are often set in one common place.